**Comparison: three ways to limit who uses Claude's Microsoft 365 connector**

An administrator who wants to narrow access for work or school accounts usually thinks in terms of people, devices or places. Microsoft Entra can express all three, but the connector supports only two.

| Limit by | Supported | Method or outcome |
|---|---|---|
| Group | Yes | Scope a Conditional Access policy to security groups, or set Assignment required on both Claude applications |
| Device | Yes | Keep a device compliance policy assigned to the Claude applications |
| Location or network | No | The policy blocks the connector for all members |

**Groups.** The connector has two Claude applications in Entra. Requiring assignment on both restricts use to assigned people. In a tenant that allows user consent it does a second job: only an administrator can then approve the applications' permissions.

**Devices.** In Anthropic's testing, the check uses a device record made when the member connects. That record exists only if the browser can prove the device to Entra. A compliant machine paired with a browser profile that isn't signed in to the organization therefore counts as not compliant. Anyone blocked with AADSTS53000 should reconnect from a device that satisfies the policy, using a browser signed in to the organization.

**Places.** Wherever the member sits, testing showed the connector's server-side requests appearing to come from Anthropic's IP ranges. A rule that confines sign-ins to an office network or VPN consequently shuts out everyone, including members who are on that network. The same holds for sign-in frequency policies. An organization that has such policies can exclude Anthropic's IP ranges from them.